**I'm new to this plugin and assumed Claude just reads the forwarded complaint and writes back. Is that all it works from in the ticket-deflector refund example?**

No, in the refund-request example for the ticket-deflector skill (Anthropic's Small Business plugin), Claude runs two lookups before it drafts anything. The PayPal lookup finds the transaction matching the customer's email address and returns its ID, amount, date, status and whether a refund has already been issued. With the made-up sample data, that is PP-3847-XXXX, USD 64.00, 2026-03-28, Completed, and no refund issued. The HubSpot lookup returns the contact's lifecycle stage, number of prior orders and notes: here Customer, 2 prior orders, and a note reading "Returning customer — sent holiday promo Dec 2025."